A stress analyst once spent days on a part whose dimensions did not match its label. The CAD tool had produced a shape, just not the requested one. She asks how an automated run avoids handing her another model like that.

The design-space-explore skill in Anthropic's Claude for Manufacturing plugin, which generates CAD variants from parameter sets, tells Claude to verify that the model actually regenerated without error before recording a variant as successful. Regeneration is the CAD tool rebuilding the geometry after parameters change. The skill ranks a silent failure as worse than an explicit one. A silent failure still produces a geometry, but not the one the parameters describe, and nothing downstream will know to distrust it. The check happens after each variant, so the existence of a shape is not taken as success.